**Can a developer turn off or add to the organization's hooks?**

A developer whose organization delivers Claude Code hooks from the Enterprise Admin Console (Claude Code 2.1.336 or later) can add personal hooks, and by default those execute alongside the organization's. An admin who wants the personal ones not to run sets `allowManagedHooksOnly`. In the other direction, a developer who puts `disableAllHooks` in their own settings doesn't switch off the hooks that came from the console. Other routes do avoid them, such as signing out or starting `claude` with `--bare`, unless the sign-in is required with managed settings.